For good performance, a production SQL query should list just the columns it needs and never use `SELECT *`. Its WHERE clauses should sit as near the base tables as they can, so that filtering happens early. Where a table offers partitions, date partitions above all, the query should filter on them. These three practices are among the performance rules that Anthropic's Data Analyst plugin sets for Claude in the `/write-query` skill.